A manga-translation studio keeps servers in Tokyo and Osaka. One engineer wrote a script that alternates Claude calls between the two cities, and a sister team in Australia wants to copy it for Sydney and Melbourne.

Neither team needs the script. Claude in Amazon Bedrock (the Messages API on the `bedrock-mantle` endpoint) works with Amazon Bedrock inference profiles. An inference profile routes requests across multiple AWS regions inside one geography, and four geographies have one: US, EU, JP and AU.

| Profile | Regions that list it |
| --- | --- |
| JP | Tokyo (`ap-northeast-1`), Osaka (`ap-northeast-3`) |
| AU | Sydney (`ap-southeast-2`), Melbourne (`ap-southeast-4`) |

The Japanese team uses JP and the Australian team uses AU. These differ from the Global endpoint type, which routes across every available region rather than one geography. AWS's cross-region inference documentation describes inference profiles.